`claims` and `user_notes_summary` are fields of `grading.json`, the grader agent's output in Anthropic's skill-creator plugin. `claims` lists claims extracted from the output and verified, each with `claim`, `type`, `verified` and `evidence`. `user_notes_summary` holds issues flagged by the executor, sorted into `uncertainties`, `needs_review` and `workarounds`. The schema's example shows:

```json
"claims": [
  {
    "claim": "The form has 12 fillable fields",
    "type": "factual",
    "verified": true,
    "evidence": "Counted 12 fields in field_info.json"
  }
],
"user_notes_summary": {
  "uncertainties": ["Used 2023 data, may be stale"],
  "needs_review": [],
  "workarounds": ["Fell back to text overlay for non-fillable fields"]
}
```